A non-lawyer who has not yet shown an attorney a reply to a charge, demand or complaint gets a list to take to one. Its risk item names privilege waiver, inconsistent factual statements and a missed affirmative defense. Other items are the allegation with its forum and deadline, the investigation's findings, documents and witnesses, whether Upjohn warnings were given, unsettled evidence or credibility disputes, the response's statements and implicit concessions, and open questions. The internal-investigation skill in Anthropic's employment-legal plugin, from the claude-for-legal repository, provides this attorney brief.